**What runs on our side for MCP Tunnels?**

*What do we install for MCP Tunnels, and which inbound port do I open for Anthropic?*

You open none. MCP Tunnels, the private beta feature that connects Claude to MCP servers in your private network, has you deploy two components:

- **cloudflared**, Cloudflare's tunnel agent
- **MCP Gateway**, which Anthropic provides

cloudflared starts the connection from inside your network, outbound only, to Cloudflare's edge. Because the connection is initiated from your side, your firewall stays closed to inbound traffic. Claude's requests then arrive through that tunnel, and the MCP Gateway passes them on to your MCP servers.